Returning a bare array or a single primitive from a Model Context Protocol (MCP) tool, with no wrapper object around it, works in the TypeScript SDK reference implementation of proposal SEP-2106, which was created on 2026-01-06 and is Final. The field that receives the value is `structuredContent`, the tool result's structured payload, and objects, arrays and primitives are all valid in it. There is an obligation attached for servers: a non-object value has to be accompanied by a `TextContent` block with the same JSON serialized, because clients that predate the proposal may break on it otherwise.